**Cyber Verification Program terms on unapproved customer work**

The Cyber Verification Program (CVP) is Anthropic's program for verified security professionals who need fewer cyber safeguard interruptions on Claude models. Its terms prohibit serving customers through a service or product without explicit approval. Doing so is a violation and is grounds for removal from the program. By default CVP is allowed only for internal use, and each customer-facing service or product requires an approval of its own.